Marcus supports a data team that signs in to AWS from inside the desktop app. He sees a new folder appear whenever an analyst starts working, and he wants to know what it holds and when it goes away.

In Claude Desktop on third-party (3P), that folder is `ccd-session-secrets/<session-id>/` in the application-data directory. It holds the short-lived AWS credentials files of a session on Amazon Bedrock or Claude Platform on AWS with in-app AWS sign-in. A session on Google Cloud's Agent Platform writes no file there.

The directory has owner-only permissions: mode `0700` on macOS, and per-user ACLs on Windows. The app creates it when the session starts and removes it when the session ends. The whole directory is also swept at each launch, at each quit, and when the user signs out of the inference provider, so Marcus has nothing to delete by hand.